A solo founder in a small town has just been turned down by a well-known startup program. She has read that its companies build most of their products with AI, and she worries that this way of working is only open to those who get accepted.

Anthropic's "The Founder's Playbook: Building an AI-Native Startup" says otherwise. Right after citing Y Combinator (YC) partner Jared Friedman on AI-generated codebases at YC startups, it adds that founders don't need to join a YC cohort to succeed. What it points to instead is a practice: founders in 2026 treat AI as core technical and organizational infrastructure. The phrase has two parts, one covering how the product is built and the other how the company is run. For the rejected applicant, the playbook's position is that this approach does not depend on cohort membership.